**What's in a company profile from the RocketReach connector?**

A company profile retrieved through the RocketReach connector for Claude contains a description, the industry, employee count, revenue, founded year, tech stack and social links. The tech stack is the set of technologies the company uses. These seven fields are the ones named in RocketReach's Claude marketplace listing, which also says the service searches 60M companies. Getting a profile is listed as its own use of the connector, separate from finding companies that match an ideal customer profile by criteria such as funding, growth or location.